**Seeing which managed sources were combined**

When an organization has Claude Code compose all of its managed sources rather than select one, an administrator can check on a developer's machine which sources went into the policy. On Claude Code v2.1.242 or later, `/status` names them on the `Setting sources` line. Environment variables are a caveat: `env` values may come from a lower source that the line never mentions. A combined policy is recognizable by the suffix `, merged`, as in `(remote + file, merged)` for server-managed settings merged with a managed settings file.